`{"type": "enabled", "budget_tokens": N}` is the `thinking` value that switches on thinking in Claude's OpenAI SDK compatibility layer for models that do not think by default, such as Claude Sonnet 4.6. The budget `N` has a floor of 1,024 and must be smaller than `max_tokens` or `max_completion_tokens`, depending on which of the two the request sets. Claude 5 and later models and Claude Mythos Preview are the exception. Thinking is already on for them, and their requests omit the `thinking` field.